The Claude Code managed settings file, `managed-settings.json`, holds Claude Desktop's SSH settings keys on a computer that has no mobile device management (MDM) policy for Claude Code. On macOS the file is at this path:

```text
/Library/Application Support/ClaudeCode/managed-settings.json
```

The keys that go in it are `sshConfigs`, `sshHostAllowlist` and `disableDesktopLocalSessions`. If the computer does have Claude Code's MDM policy, the admin uses the policy instead. The procedure covers users who sign in to Desktop with a Claude account.